# Worked example: moving to the unified HIPAA configuration to use Remote Control

A Claude Enterprise organization with a Business Associate Agreement (BAA) runs Claude Code under the earlier HIPAA configuration, which applies to Claude Code (local mode) and Cowork (local mode). Its developers ask for Remote Control and cloud sessions.

**The obstacle.** The earlier configuration doesn't offer cloud sessions, cloud scheduled tasks, or Remote Control.

**The option.** The unified HIPAA configuration, an Enterprise organization setting for organizations that handle protected health information (PHI) under a BAA with Anthropic, includes all three. It also includes chat, Claude Code (local mode), Cowork (local mode), and unified Claude. It restricts features in these products, so the team reads what applying it changes before going ahead.

**The effect on local work.** A developer worries about losing transcripts in the switch. Going from the earlier configuration to the unified one doesn't delete local work, although the cleanup already running on developers' computers keeps running.

**Who does what, in order.**

| When | Who | Action |
| :- | :- | :- |
| Before | IT or security administrator | Prepares computers, beginning with a backup of local work |
| The change itself | Primary Owner | Applies the unified configuration |
| After | The setup team | Confirms the configuration on a computer, then checks which cloud features stayed on |
| At least 1 hour after | An Owner | Turns on cloud sessions and Remote Control |

If the Primary Owner applies the configuration at 9:00, the Owner turns on cloud sessions and Remote Control at 10:00 or later.